**Which ID goes in the URL when approving a connector request? I've seen both `mcpd_` and `mcpsrv_` prefixes.**

Use the `mcpd_` one. The path parameter `directory_connector_id` of Approve Connector Request in the Claude Admin API is the ID of the connector's listing in the connector directory:

```http
POST /v1/organizations/connector_requests/{directory_connector_id}/approve
anthropic-beta: ce-connectors-2026-09-16
```

You can read it from `directory_connector.id` on a Connector Request (the members' gathered requests for one listing) or on a Connector Request Block (which stops members from asking for a connector). The value is the same in both places. An `mcpsrv_` ID is something else: it identifies the organization's own Connector for that listing and appears as `connector_id` in the response. This endpoint is in beta and limited to Claude Enterprise organizations.